**My inventory isn't boxes on a shelf. One client sells stays by date and another sells phone plans with regulated fees. Is Claude for commerce only modeled on retail?**

Both cases have their own example in Claude for commerce, the open-source blueprint for shopping and merchant agents. Each one includes a storefront and a merchant portal over fictional data.

The travel storefront has date-bound inventory and an itinerary component. Its portal offers an occupancy calendar and rate moves over a date window.

For telecom, the storefront has account context, a plan matrix, and fee disclosures authored by the server. The telecom portal shows plan mix, makes price moves that state which lines are affected, and treats regulated fees as protected.